Staging and production servers for a pet-insurance FAQ assistant get their tokens from the same issuer, and so do the build runners. Only the production back end should be able to speak for the product when insurers link up to pay their own Claude usage.

For a Linked billing app (beta, Claude API), the match settings on the **Client authentication** tab in the Claude Console decide this. `auth.claude.com`, Anthropic's authorization server, accepts any token from the selected identity provider that fits them. A loose match would therefore admit staging and build tokens too.

There are two ways to express the match. A **Subject pattern** is checked against the token's `sub` claim. Claim conditions can be set instead under **Advanced match options**. The team compares the claims in each environment's tokens, then writes a match as narrow as the production back end allows and clicks **Save**.